**Can a cheap Claude model ask a smarter one for help partway through a task?**

*My agent runs on a small model to save money, but it sometimes picks a bad plan. Is there a built-in way for it to get a second opinion without me writing a router?*

Yes, that is what the advisor tool on the Claude API (beta) does. It involves two models. The executor model is the faster, lower-cost one that handles your request. The advisor model is a higher-intelligence one that the executor can consult in the middle of generation for strategic guidance. When consulted, the advisor reads the conversation and returns either a plan or a course correction. The executor then picks the task back up, so the advisor guides the work and the executor carries it out.